# Design note: running a long-lived self-hosted worker

**Context.** A managed agent's tools will run on our host through the beta environment worker in the Anthropic Python SDK. `client` is an `AsyncAnthropic` instance, and `deploy` is our own `@beta_async_tool` function.

```python
await client.beta.environments.work.worker(
    environment_id=os.environ["ANTHROPIC_ENVIRONMENT_ID"],
    environment_key=os.environ["ANTHROPIC_ENVIRONMENT_KEY"],
    workdir="/workspace",
    tools=lambda env: [*beta_agent_toolset_20260401(env), deploy],
).run()
```

**Lifetime.** `run()` loops until its task is cancelled, so shutdown means cancelling that task.

**Tool list.** We pass a function, which the worker calls with each session's `AgentToolContext` (the workdir and skills context). A fixed list is also accepted. The default, `beta_agent_toolset_20260401(env)`, would omit `deploy`.

**Isolation.** The worker goes in a container we control. The file tools cannot leave the workdir, but `bash` executes unrestricted commands on the host. The runner's `ANTHROPIC_*` variables, including the environment key read above, are not inherited by `bash`. Setting the shell's environment is done with `AgentToolContext(env=...)`.

**Concurrency.** We keep the default, under which calls run one at a time. Raising `max_concurrent_calls` makes the calls of different session threads run concurrently, and `None` removes the limit. Either setting requires every tool to be safe for concurrent calls, so `deploy` needs a review first.

**Rules for tool authors.**

- An async tool must not block. Blocking work goes through `anyio.to_thread.run_sync`.
- A sync tool, decorated with `@beta_tool`, is the alternative. It calls async code with `anyio.from_thread.run`.
- A call can be cancelled by an interrupt or by the 325 s limit. Whatever an async tool awaits in order to clean up has to be shielded.